**Reaching Razorpay merchant data from Claude**

A merchant who wants to get at Razorpay account data directly from Claude is the audience for one entry in the Claude marketplace on claude.com. That entry is the Razorpay plugin, whose one-line tagline reads "Turn Claude into your Razorpay Dashboard Assistant". Its opening promise is direct access to merchant data from within Claude.